**The `thread` argument of the Python tool runner**

`thread=False` is an option of `client.beta.messages.tool_runner()` in the Anthropic Python SDK. By default the runner keeps its conversation in a message thread. Passing `thread=False` makes it send the whole history with every request instead. The option also governs mid-run edits: `system` and `tools` cannot change during a run unless the runner was created with `thread=False`.

```python
runner = client.beta.messages.tool_runner(
    max_tokens=1024,
    model="claude-sonnet-5-6",
    tools=[sum],
    messages=[{"role": "user", "content": "What is 9 + 10?"}],
    thread=False,
)
```